**Letting Claude see incidents and who is on call**

A team handling an incident in a channel may want Claude to look up the open PagerDuty incident or check the on-call schedule. In Claude Tag, those reads come from the PagerDuty connector, and they work in every channel that has it switched on. The requests to PagerDuty are made with Claude's own credential rather than a person's.